Two tickets are open for a ski-resort concierge built on Claude Fable 5.2. One asks to keep chats alive while a history-editing bug is fixed. The other asks for a log of when a handoff to another model loses earlier reasoning.

A single beta header on Messages API requests serves both:

```text
anthropic-beta: thinking-binding-controls-2026-08-01
```

For the first ticket, the header is the requirement for setting `thinking.block_binding.prefix_mismatch_behavior` to `"drop_block"`. With that value, thinking blocks invalidated by a change to `system`, `tools`, or earlier messages are dropped instead of causing a 400 error. It's a stopgap only, as dropping blocks can raise output tokens.

For the second, the header makes `input_transformations` list every thinking block that was dropped because the conversation switched to a model that can't read it. Each entry carries `reason: "model_binding_mismatch"`.